A reviewer checking whether a Python service covers every Claude API failure can walk down a seven-item list. The handler deals first with a bad request, second with an invalid API key, third with a key missing permissions, fourth with an invalid model or endpoint, fifth with rate limiting, sixth with other API status errors, and last with network trouble. In the Anthropic Python SDK, the `except` clauses around `client.messages.create(...)` name these, in the same sequence, as `anthropic.BadRequestError`, `anthropic.AuthenticationError`, `anthropic.PermissionDeniedError`, `anthropic.NotFoundError`, `anthropic.RateLimitError`, `anthropic.APIStatusError` and `anthropic.APIConnectionError`.